A travel-booking chatbot doesn't call the Claude API directly. Its requests pass through a gateway that looks at the model name and adjusts settings to suit. After the developer switches to Claude Opus 5.6, requests fail even though the chatbot's own code looks correct.

The gateway is a likely cause. A framework or gateway that adapts requests by model ID has to recognize `claude-opus-5-6`. A release that doesn't know the ID can go wrong in two ways: it might reject the ID, or it might send settings that Claude Opus 5.6 rejects. Sampling parameters are an example, since `temperature`, `top_p` and `top_k` can cause a 400 error on Claude Opus 5.6.

The developer should check that the gateway release in use recognizes `claude-opus-5-6` before routing the chatbot to it.